**Keeping a mod's settings and history between sessions**

Settings, history, and other data a user expects to see again have to carry over from one Claude Code session to the next. A mod keeps such values in `$.store`, its key-value store. They go away in two ways: the mod deletes them, or the store goes unread and unwritten by every session for `cleanupPeriodDays`. Anthropic-hosted cloud sessions are an exception where a value may be absent earlier, so give each read a default in JavaScript:

```javascript
count = (await $.store.get('count')) ?? 0
```